Nothing changed in the code of a knitting-pattern converter, yet this morning every `ant` command its developer runs against the Claude API fails authentication. He starts inspecting his network and proxy settings, reasoning that a sign-in he uses constantly can't have run out.

It can. `ant auth login`, the browser sign-in of Anthropic's `ant` CLI, stores a profile with a short-lived token and a refresh token used to renew it. Refresh tokens eventually hard-expire, and the expiry doesn't slide forward with use, so frequent activity buys no extra time.

When a profile that used to work starts failing auth, logging in again comes before any other debugging:

```sh
ant auth login --profile knitting
```

One exception applies to applications built on the Ruby gem, which has its own guidance to check first.